A marketing coordinator has tuned a card design in an interactive tool and now wants to ask an AI assistant to build it. Earlier tools gave her a long list of numbers that she had to rewrite as a request.

Playgrounds made by the Playground plugin, which is listed in the Claude marketplace, handle that step differently. A playground is a single-file HTML explorer with visual controls, a live preview panel and a prompt output. That prompt output uses qualitative, human-readable language rather than raw value dumps. Because it reads as natural language, it is ready to paste directly into Claude or other tools.

Her steps are short: she adjusts the controls until the preview looks right, presses the one-click copy button, and pastes the text into Claude or another tool.